**Worked example: an ai-governance-legal interview with nothing on file**

Suppose a lawyer runs the cold-start-interview skill of the ai-governance-legal plugin, from Anthropic's claude-for-legal repository, at a company that has none of the documents the interview asks for. The skill has a path for this case, which it calls the "I have nothing" path.

**Part 5.** Claude asks for seed documents, the company materials it would normally read to learn real positions. The lawyer says none exist. Under the skill's instructions, Claude offers to set up a baseline practice profile, the file that the plugin's other skills read, from the interview answers alone. It flags every section that rests on what the lawyer said rather than on a reviewed document, and explains: "Those are the sections to check hardest."

Claude then names the two things to nail down first. One is the use case red lines, the AI uses that are an automatic no, which the triage skill needs in order to work correctly. The other is the company's vendor positions, which allow the next incoming agreement to be reviewed. The scripted offer is: "We can build those from scratch in the next 20 minutes if you want."

**Part 6.** Claude asks where completed AI impact assessments, triage results and vendor AI reviews are saved. The question matters because /policy-monitor crawls that folder to detect when practice has drifted ahead of the written AI policy. The lawyer answers that outputs aren't saved anywhere yet. Claude explains that policy-monitor will still work in direct-query mode, answering questions of the form "we want to start doing X, does our AI policy cover it?" The crawl sweep, however, will have nothing to scan until the team starts saving outputs.